An economics lecturer wants market figures for his slides but has never written a line of code. Documentation about requests and parameters puts him off, and he wonders whether he can get the numbers without learning any of it.

The Twelve Data connector for Claude is built for that case: its Claude marketplace listing says to "ask in plain English, no API knowledge needed." An API is the programming interface through which software requests data, and an endpoint is the address in it that serves one kind of data. The lecturer describes what he needs in ordinary words, such as the price history of a currency pair. The connector then does three things automatically: it selects the right endpoint, builds the parameters for the request and returns clean results. He doesn't have to know which endpoint exists or how its parameters are written.